**I'm automating the admin side of our Claude account. What shipped for administrators in August 2025 that I could script against?**

August 18, 2025 brought two releases for that audience. The first was the Usage and Cost API, which allowed administrators to monitor their organization's usage and cost data programmatically. The second was a new endpoint in the Admin API for retrieving organization information. Choose between them by the question your script has to answer: how much the organization used and what it cost is the job of the Usage and Cost API, while information about the organization itself comes from the Admin API endpoint.